For Claude to discover an Agent Skill, it needs a statement of the Skill's function together with the situations that call for it. Listing only capabilities leaves out half of that information, since the specific triggers or contexts for use belong there too. Precise wording and key terms are expected, for instance "git diffs", "commit messages" and "staged changes" for a commit-message Skill. The place for this text is the `description` field of the YAML frontmatter in `SKILL.md`.